**Add key**, found under **Encryption keys** on the Claude Console's Data retention page, registers an AWS KMS key for customer-managed encryption keys (CMEK) on Claude Platform. Clicking it starts a two-part dialog. First, enter a **Display name**, select **AWS KMS** and click **Continue**. Second, paste the key's ARN, the identifier copied from AWS, into **KMS key ARN** and click **Add**.